**Resuming a cut-off reply on Claude Haiku 5.5 without an assistant turn at the end**

*We used to append the partial text as a final assistant message. We used similar prefills for labels and for skipping "Sure, here's…" intros.*

Claude Haiku 5.5 rejects such prefills with a 400 error, so replace each one according to its purpose. For the interrupted reply, move the continuation into the user message:

```text
Your previous response was interrupted and ended with `[previous_response]`. Continue from where you left off.
```

For output format, use structured outputs. Your labels are a classification task, where tools with enum fields also work. To drop preambles, ask for a direct answer in the system prompt. Any prefill that served as a context reminder belongs in the user turn.